Windows Subsystem for Linux (WSL) is a place where Windows users can install Anthropic's `ant` CLI. Inside WSL, run the curl install command:

```bash
curl -fsSL https://platform.claude.com/install/ant.sh | sh
```

One condition follows for anyone who signs in with the CLI inside WSL, for example to work with Claude Managed Agents (beta): the code must run in WSL too, so that it finds the sign-in.